A publishing house's engineering lead has one rule: nothing in the manuscript review tool may depend on a beta feature. A design note from November 2024 shelved several ideas for that reason, including overnight bulk reviews, reading illustrated PDFs, and reusing the house style guide cheaply.

The note expired on December 17, 2024, when five features became available in the Claude API without a beta header, the request header used to opt in to a beta:

- Models API
- Message Batches API
- Token counting API
- Prompt caching
- PDF support

Each shelved idea maps to one of them. The Message Batches API handles bulk reviews asynchronously at 50 percent of the standard API cost. PDF support analyzes both text and visual content, which covers illustrations. Prompt caching reuses the style guide. The team can call these features with no beta header attached.